A piano-lesson marketplace had its Claude setup built by a contractor, in the contractor's own organization. Now the marketplace has an organization of its own, and the handover note says: change the ID, swap the credentials, run apply.

That shortcut carries a risk with the Anthropic Terraform provider. After a switch of organizations, the provider can stop with `Resource belongs to another organization`. It doesn't always end there, though. If the plan would create a resource again, applying it leaves the original outside Terraform, so the contractor's copy is no longer managed by this configuration.

The `organization_id` check passes in this case, because it confirms only that the credentials belong to the pinned organization, and both were changed together. The team should read the plan before applying, treat each create for an existing resource as an original that will be left behind, and agree with the contractor what happens to those.